**Briefing: GitHub SEO Skill by Devkind**

GitHub SEO Skill by Devkind is a plugin in the Claude marketplace, where its page sits at claude.com/marketplace/plugins/github-seo-skill-by-devkind. Devkind made it, and the listing carries the label "Anthropic verified." These two attributions are separate: Devkind is the maker, while Anthropic's name appears in the verification label.

The listing classifies the plugin as an Agent Skill and gives its subject as GitHub SEO. SEO stands for search engine optimization, the work of making something easier to find through search, and here it is applied to projects on GitHub.

In full, the listing's description reads: "Agent Skill for GitHub SEO: repo audit, search-ready README, pre-publish secret scan, launch order and MCP registry submissions."

That sentence names five areas of coverage:

1. A repo audit, where "repo" is short for repository.
2. A search-ready README, the README being the file that introduces a repository to its visitors.
3. A pre-publish secret scan, which by its name takes place before publication.
4. Launch order.
5. MCP registry submissions, where MCP stands for Model Context Protocol.